**Q: I want to validate project tag values client-side before calling the Claude Admin API. What exactly triggers `invalid_tag_value`?**

The project tags API, in beta for eligible Claude Enterprise organizations, returns `invalid_tag_value` with HTTP `400` unless the value passes all of these checks:

- It is a string of 1 to 256 characters.
- It has no leading or trailing whitespace.
- It doesn't begin with `anthropic:` in any letter case, so `Anthropic:` and `ANTHROPIC:` are rejected too.
- It contains no control, line-break, invisible or blank-looking characters.

One exception to the string rule applies to a project's own tags, which also take `null`. There, `null` removes the key's value from the project.